**Can I use a slim base image without bash for a per-session Managed Agents sandbox? And must `curl` be there at runtime?**

Bash is required: the base image must provide `/bin/bash`. The build uses `curl` only to download the `ant` CLI. For the Claude Managed Agents (beta) spawn-script setup, the image installs `ant` and makes `ant beta:worker run` the entrypoint:

```dockerfile
FROM your-base-image
ARG ANT_VERSION=2.24.0
ARG TARGETARCH
RUN ARCH=$([ "$TARGETARCH" = "arm64" ] && echo arm64 || echo amd64) && \
    curl -fsSL "https://github.com/anthropics/anthropic-cli/releases/download/v${ANT_VERSION}/ant_${ANT_VERSION}_linux_${ARCH}.tar.gz" \
 | tar -xz -C /usr/local/bin ant
WORKDIR /workspace
VOLUME /workspace
ENTRYPOINT ["ant", "beta:worker", "run"]
```

At startup, the sandbox takes its session details from environment variables. It handles that single session and then exits.